The Individual Contributor License Agreement v2.2 for the Anthropic SDK for Rust applies to a Contributor's present and future Contributions submitted to Anthropic, PBC. It also places an obligation on the company. In return for the Contributor's acceptance of the terms, Anthropic, PBC shall not use those Contributions in a way that is contrary to the public benefit or inconsistent with its bylaws in effect at the time of the Contribution.